**My provisioning job may run twice. I'm counting on the Claude API to reject a second RBAC Group called "Engineering" as a duplicate. Safe assumption?**

No, that assumption is unsafe. On the Create RBAC Group endpoint, `POST /v1/organizations/rbac_groups`, the `name` parameter is not uniqueness-enforced. The Claude API won't stop two groups from sharing a name, so a repeated run can leave you with two groups called "Engineering". If duplicates would be a problem, your job has to guard against them itself, for example by recording the `id` returned from the first successful call and skipping creation when it already has one. This beta endpoint is available to Claude Enterprise organizations only.